A consultant copied a bucket-lookup command from a client that calls `api.anthropic.com` with an API key. His new client uses Claude through AWS and has AWS credentials, so the command needs a different host and authentication.

On Claude Platform on AWS, the beta Get External Storage endpoint retrieves one External Storage, a bucket in the organization's own cloud account. The request is signed with AWS SigV4 and carries an `anthropic-workspace-id` header:

```bash
curl https://aws-external-anthropic.$AWS_REGION.api.aws/v1/organizations/external_storage/$EXTERNAL_STORAGE_ID \
    -H 'anthropic-version: 2026-10-21' \
    -H 'anthropic-beta: efs-2026-10-01' \
    --aws-sigv4 "aws:amz:$AWS_REGION:aws-external-anthropic" \
    --user "$AWS_ACCESS_KEY_ID:$AWS_SECRET_ACCESS_KEY" \
    -H "x-amz-security-token: $AWS_SESSION_TOKEN" \
    -H "anthropic-workspace-id: $ANTHROPIC_AWS_WORKSPACE_ID"
```

The region appears in both the host and the signing string, and the session token goes in `x-amz-security-token`. For storage whose `provider_config.type` is `aws`, he sets `EXTERNAL_STORAGE_ID` to the bucket ARN, `arn:<partition>:s3:::<bucket_name>`, where `<partition>` is the partition of the bucket's region.